**Q: My understanding is that we shouldn't print "Guaranteed" on a landing page unless a real guarantee stands behind it. Is that how the claude-for-legal marketing review sees it?**

It is. The marketing-claims-review skill, in the product-legal plugin of Anthropic's claude-for-legal repository, says the word belongs in marketing copy only if the company actually offers a guarantee with terms. The reason it gives is that the word creates warranty exposure.

"Guaranteed" appears among the skill's absolute claims, the category of statements that leave no room for error and that one counter-example makes false. For that whole category, the skill says to research whether qualifications cure the issue in the applicable jurisdiction.